To catch gaps in its Claude Enterprise security report, a florist delivery network stores the control IDs from every run and warns when one disappears. The developer assumes that no warning means the list is complete.

It does not. The Compliance API Security posture response (`GET /v1/compliance/organizations/{organization_id}/security_posture`) leaves out some controls that the Security posture page counts, and it does not name them. Both the passed number and the total can therefore come out lower than the page's.

```python
seen_before = set(stored_ids)  # ids from this organization's earlier responses
omitted_now = seen_before - {c["id"] for c in posture["controls"]}
```

This comparison of `id` values finds a control that an earlier response listed and the current one omits. A control that no response has ever listed stays invisible to it. In either case, the report must not count an omitted control as Passed.